At a manufacturing plant, Sofia has set up three AI helpers that pass messages to one another: one reads supplier emails, one plans schedules and one updates inventory. The email reader has no access to inventory, so she considers it low risk.

Anthropic's guide "Zero Trust for AI Agents" gives her reason to look again. It describes multi-agent coordination, which enables agents to communicate with other agents, and warns about the trust relationships this creates. Those relationships let attackers compromise one agent and pivot through others, "potentially reaching systems the initial target couldn't access directly." In Sofia's setup, an attacker who compromised the email reader could potentially move through the scheduler to the inventory agent and reach records the email reader was never given. Its direct permissions alone do not show how far an attack might travel.